The `daily-production-report` skill in Anthropic's Claude for Manufacturing plugin proposes a reschedule or changeover move for each significant exception in the morning production report. The proposal states the specific move, what it displaces, what still misses its date, and what was checked versus not checked. It is drafted for the plant's scheduler and is never applied.